**`auto` and content that is not your intent in Claude Managed Agents**

Under `auto`, the Claude Managed Agents permission policy where the server evaluates each tool call, four kinds of session content do not count as the developer's intent: a tool result, a fetched webpage, an MCP server's response, and a message between session threads. The server can still read all of them. Text inside them can influence a decision, even toward allowing a call.